**Our diligence extraction has no expiration date for one contract. Won't `/material-contract-schedule` just fill in a reasonable estimate?**

It is instructed not to. The material-contract-schedule skill in Anthropic's claude-for-legal repository tells Claude to pull the data for each schedule entry from existing diligence extractions, and its rule for gaps is: "If a field is missing, flag it — don't guess." For your contract, the missing term or expiration should therefore come back flagged. The same rule covers the other fields that a material contracts schedule typically needs, such as the counterparty name, the date or the annual or total value.